**Q: Claude Code keeps getting 529s and retries sooner than I'd like. Knob for this?**

Use the `CLAUDE_CODE_OVERLOADED_RETRY_BASE_DELAY_MS` environment variable, which Claude Code 2.1.292 added on October 6, 2026. A 529 response means the request was refused as overloaded, and Claude Code retries it with backoff, a wait between attempts that starts from a base delay. The variable sets a longer base delay for that backoff, so the retries are spaced further apart. Its scope was given as retries of overloaded (529) requests. Because the variable first appeared in 2.1.292, run `claude --version` before relying on it.